**The "Enable for your organization" toggle for standalone Claude Design**

The "Enable for your organization" toggle, found under "Claude Design [standalone]", turns on standalone Claude Design at claude.ai/design for a Team or Enterprise organization. It does not enable Claude Design in conversations or the Artifacts tab, which has a separate setting. On Enterprise plans, admins can also control and phase access to the standalone tool with custom roles, using the Design capability listed under Artifacts. Standalone Claude Design is due to close.